**Q: Starting a fresh Go service. How do I construct a client for Claude Models on Google Cloud (Anthropic managed)?**

Fetch the `/v2` module of the Go SDK:

```bash
go get github.com/anthropics/anthropic-sdk-go/v2
```

Import its `googlecloud` package and call `NewClient` with a context and a `ClientConfig`:

```go
import (
	"context"

	"github.com/anthropics/anthropic-sdk-go/v2/googlecloud"
)

func newClient(ctx context.Context) (*googlecloud.Client, error) {
	return googlecloud.NewClient(ctx, googlecloud.ClientConfig{})
}
```

`googlecloud.NewClient` returns two values, a `*googlecloud.Client` and an error, so the caller has to check the error before using the client. This is the beta Go client for the Anthropic-operated Claude API reached through a Google Cloud project, and the latest SDK release is the one to use. Keep `/v2` in every SDK import, since mixing it with the bare module path doesn't compile.